A front-end team's administrator watches Claude start a local preview of a web app and wonders why the company's sandbox rules didn't apply to it. The team's Macs run Code sessions in Claude Desktop on 3P through a corporate launcher that confines Claude Code in its own sandbox.

Not every tool goes through the launcher. Claude Desktop itself runs some of Claude's tools, outside both the launcher and its sandbox. The development server for the Browser pane is one, and the Terminal pane's tools are another. To turn them off, the administrator adds two entries to the `disabledBuiltinTools` setting: `mcp__Claude_Browser__preview_start` for the development server and `mcp__terminal` for the Terminal pane's tools.

These two are not the complete set. The pull request tools, the tools that act on the Mac, worktree hooks and users' local MCP servers also run outside the sandbox and need their own settings.